`provider.add_span_processor(...)` attaches a span processor to an OpenTelemetry tracer provider. With `SimpleSpanProcessor(ConsoleSpanExporter())` as its argument, the provider prints each span from the Anthropic Python SDK to the console. Adding the processor is one part of the setup. The provider also needs to be registered, and that has to happen before the first Claude API call you intend to trace.

```python
from opentelemetry import trace
from opentelemetry.sdk.trace import TracerProvider
from opentelemetry.sdk.trace.export import ConsoleSpanExporter, SimpleSpanProcessor

provider = TracerProvider()
provider.add_span_processor(SimpleSpanProcessor(ConsoleSpanExporter()))
trace.set_tracer_provider(provider)
```